**Q: Omnisend MCP tool list? How many, and what names?**

There are seven. The Claude marketplace page for Omnisend MCP, the plugin for building, analyzing and improving Omnisend marketing from Claude, lists them in alphabetical order:

```
omnisend_create
omnisend_delete
omnisend_query
omnisend_reference
omnisend_search
omnisend_tool_schema
omnisend_update
```

Every name starts with the prefix `omnisend_`. None of the seven has campaigns, automations or segments in its name, although the marketplace page says the plugin lets you create campaigns and automations, build segments and explore your Omnisend data directly from Claude. The page gives the tools by name only, without a description or parameters for each one.